To see review cases across all the organizations an API key has access to, a caller of Anthropic's beta Compliance API sends `GET /v1/compliance/review/cases`. Open and closed cases come back together when the request leaves `status` unset, and newest first is the default ordering. This call on the Claude Platform is named List Review Cases.